**Q: What do I get back after a Haloo search in Claude?**

Haloo's listing in the Claude marketplace says that every Haloo Trademark Clearance search generates two things. The first is a ranked retrieval set, meaning the records the search retrieved, placed in ranked order and given conflict scores. The second is a clearance memorandum, which is editable. According to Haloo, the memorandum contains three components: a stoplight risk assessment, key citations, and legal analysis specific to the jurisdiction. That jurisdiction-specific analysis fits how the searches are scoped, since each one covers a single mark in a single jurisdiction.